# Comparison: evidence for a Messages API message and for an agent session

A Safety Case under Enterprise Frontier Safeguards (beta) lists the flagged messages and says where each message's Transcript is. What the investigator does next depends on where the message came from.

| | Messages API request | Claude Managed Agents session |
| --- | --- | --- |
| The Transcript gives you | The prompt and response, plus `metadata.user_id` if you set it | The session's ID in place of the prompt and response |
| What to follow | The message `id` (`msg_...`), matched against your logs | The session's events, and each thread's events if it has threads |
| Gap to expect | Logs cover only requests made after logging began | Events might not include the flagged content |

For Messages API traffic, Anthropic recommends recording every response's `id` alongside your own user ID, and an early start often makes sense. An opaque value in `metadata.user_id` offers a second route to the sender.

For an agent session, take the session ID from the Transcript file or read the message through the Safety Cases API (beta, select platforms). Listing events requires a Developer API key that can view sessions in the Safety Case's workspace. Go through the entire session, because its events aren't a complete record of what Claude received and produced.

Evidence can disappear on both paths. Transcripts expire, so copy the ones your team needs. Deleting a Managed Agents session erases its events permanently, and Anthropic recommends leaving the session in place until you have responded.